**MCP changes in Claude Code 2.1.139**

`CLAUDE_PROJECT_DIR` is passed in the environment of MCP (Model Context Protocol) stdio servers as of Claude Code 2.1.139, matching what hooks receive. Plugin configs can reference it in commands in this form:

```
${CLAUDE_PROJECT_DIR}
```

The Reconnect action in `/mcp` also changed in that release. It picks up edits to `.mcp.json` without a restart, and when reconnecting fails it shows the HTTP status and URL. In addition, reconnect retry for remote MCP servers on transient failures was enabled for all users.